**Just created an app for signing in with Claude and touched no settings. Which algorithm should my JWT library be told to allow?**

Allow ES256. ID tokens for your app are signed with ES256 unless you switch the app to RS256 in the Claude Console.

Don't copy the list from the discovery document, the configuration published at `https://identity.anthropic.com/users/.well-known/openid-configuration`. Its `id_token_signing_alg_values_supported` field names both `ES256` and `RS256`, but your app uses one of them. Accept only the algorithm that your app is set to. The exception is during a switch from one algorithm to the other.

Signing in with Claude is a Beta Service, so parameters and behavior can change during the beta.